Nothing seems different moments after a courier cooperative finishes publishing split metadata, the pair of edited OAuth discovery documents that direct Claude Enterprise through an MCP tunnel. The developer of the dispatch MCP server asks whether the connector must be rebuilt for Claude to notice.

The answer depends on the connector's current state. If the MCP server has none, an Owner adds one with **Tunnel OAuth configuration**, the setting that stores OAuth URLs on the connector, turned off. If a connector exists with that setting on, an Owner removes it and adds it again with the setting off, and members have to connect again. Any other connector only needs a 5-minute wait, so that Claude reads the metadata again at the next sign-in. The cooperative's connector never had the setting on, so the developer waits 5 minutes and signs in.